**Q: I've installed the anthropic Python package and I want OpenTelemetry traces of my Claude calls. Which argument do I pass to the client?**

None. The anthropic Python SDK emits spans (timed steps with attributes) into the global tracer provider, so you register one before the first call you want traced. The package depends only on `opentelemetry-api`, which records nothing by itself, so install `opentelemetry-sdk` and an exporter too.

```python
import anthropic
from opentelemetry import trace
from opentelemetry.sdk.resources import Resource
from opentelemetry.sdk.trace import TracerProvider
from opentelemetry.sdk.trace.export import SimpleSpanProcessor
from opentelemetry.sdk.trace.export.in_memory_span_exporter import InMemorySpanExporter

provider = TracerProvider(resource=Resource.create({"service.name": "otel-cookbook"}))
provider.add_span_processor(SimpleSpanProcessor(InMemorySpanExporter()))
trace.set_tracer_provider(provider)
client = anthropic.Anthropic()
```

The provider creates spans, span processors receive them, and exporters deliver them. SDK tracing is in beta, so span names and attributes can change between versions.